**My MCP server isn't on the public internet, and I planned to reach it with an MCP tunnel from Claude Platform on AWS. Is that possible? Any other gaps I should know about?**

MCP tunnels are not currently available on Claude Platform on AWS. The platform supports only MCP servers that are exposed over the public internet, so a server without public exposure can't be used that way.

Several other capabilities are missing too. Fast mode isn't offered, and there are no OpenAI-compatible API endpoints. Two beta features, linked billing and workload authorization grants, are also unavailable. These are among the exceptions to the platform's feature parity with the first-party Claude API.